**Q: My backend runs the search and pastes the results into the prompt. Does that still count as RAG if Claude never searched anything?**

It does. Retrieval augmented generation (RAG) means that relevant information is retrieved from an external knowledge base at runtime and passed to the model along with the original query. The model itself does not necessarily retrieve the data, so a backend that does the lookup fits the definition. The other arrangement is also possible: with tool use and a retrieval function, the model can retrieve the data itself. Either way, the retrieved material goes into the context window, the text the model can reference while generating, and guides the output.